**Q: S&P Global Sales/BD tear sheet running long. What gets dropped?**

Sections come off the bottom of the list. The Sales / Business Development reference in the S&P Global plugin's tear-sheet skill lists its sections in priority order and says to "Cut from the bottom if space is constrained." The list opens with these four:

1. Company Header
2. Company Overview
3. Strategic Priorities & Management Commentary
4. Financial Snapshot

Anything ranked below the Financial Snapshot is therefore removed before these four are touched, and the Company Header is the highest priority of all.